# Troubleshooting: imports, installs and property errors in `@anthropic-ai/bedrock-sdk`

These entries cover Anthropic's TypeScript SDK for Amazon Bedrock.

**A subpath import no longer resolves.** An import such as this one broke in version 0.7.0 (2024-01-31):

```ts
import { Completion } from '@anthropic-ai/bedrock-sdk/resources/completions';
```

That release restructured the Bedrock SDK to rely on the main `@anthropic-ai/sdk` package instead of duplicating everything, and all subpath imports stopped working. Replace `@anthropic-ai/bedrock-sdk` with `@anthropic-ai/sdk` in the import.

**`AnthropicBedrock.Completion` is missing.** The 0.7.0 restructure also stopped exporting types through the default import. `AnthropicBedrock.APIError` and `AnthropicBedrock.HUMAN_PROMPT` were affected too. Take them from the main SDK:

```ts
import Anthropic from '@anthropic-ai/sdk';

type Completion = Anthropic.Completion;
```

**Reading `userProfiles` throws an `AnthropicError`.** This behavior was added in version 0.36.0 (2026-10-20). The `AnthropicBedrock` client doesn't serve user profiles, so reading `userProfiles` or `beta.userProfiles` on it throws. The read alone triggers the error.

**`user_profile_id` shows up in a request body.** Version 0.36.0 began sending `user_profile_id` in the body of Messages requests and token counting requests made with the `AnthropicBedrockMantle` client.

**Importing the package's `package.json` fails.** Check the installed version. Support for importing `package.json` from each package was added in version 1.3.0 (2026-12-09).

**You want to install from the repository.** Version 0.5.0 (2023-11-21) allowed installing the package directly from GitHub.